After an afternoon of work with Claude, a yoga teacher has a finished page that lists her classes. She owns a domain and wants the page to appear there. Her business partner, who has a website with WeInc, wants the same thing for his site.

Both goals are covered by the Domain for Anything by WeInc plugin, which can put a page made in Claude, or a WeInc website, on the user's own domain. Each of them needs a WeInc account, and one can be created free when Claude asks them to sign in. The partner has one more condition to check: putting a WeInc website on one's own domain is part of Starter, a WeInc offering. Either can begin in chat with the plugin's starter prompt "Use my own domain".